**Q: I'm an admin on our Claude Enterprise plan and someone forwarded me a link to an Anthropic webinar on securing Claude. Is it aimed at people like me, and how long is it?**

It is aimed at you. "Securing & Governing Claude: The Compliance API and Security Integrations" was built for Enterprise plan admins and for security, compliance and governance teams. It runs 30 minutes and is available on demand. Anthropic's Product team presents it, and the subject is recent launches that help an organization secure and govern Claude. The featured speakers are Dor Fledel from Product, Mark Dominguez from Customer Success and Ally Mueller from GTM, all at Anthropic. The session also includes a preview of what is coming and time for Q&A.